**Reviewer's checklist: failures and design in an SDK helper**

A reviewer reading a pull request to the anthropic-sdk-typescript repository can test a new helper, meaning hand-written public code built on the generated client, against the shared client-library rules in CLAUDE.md.

- **Can callers single out this failure?** Where a caller may want to handle it separately, it needs a type or value to match on that follows the SDK's existing error design.
- **Was a new error type necessary?** Existing types are reused first. A family of related failures is allowed its own type.
- **Is the underlying error preserved?** The original stays attached as the cause.
- **Does the message tell the reader what to do?** Actionable text names three things: the option, where its value came from, and the fix.
- **Do several checks share one message?** Each failed check should have its own, showing the actual value unless that value is a secret.
- **What happens when two options conflict?** The result is an error. A warning is not enough.
- **Did the SDK previously ignore the option now being rejected?** If so, the rejection is a breaking change, and the option has to be deprecated first.
- **Where is the helper attached?** One that makes requests hangs off the resource it belongs to.
- **Can the caller alter something described as immutable?** The helper must not hand out a reference that would let them.